Looking up configured rate limits normally involves an Admin API key and requests to `https://api.anthropic.com`. An application on Anthropic's managed Google Cloud offering uses neither. It sends the request to that platform's base URL and authenticates with that platform's credentials. This arrangement covers the limit-reading endpoints of the Rate Limits API, and the platform's full name is Claude Models on Google Cloud (Anthropic managed).